**Worked example: a company with a customer-facing product applies for EFS**

A software company on Claude Platform sells a product built on Claude and serves its customers from a dedicated organization that already has Legacy zero data retention (Legacy ZDR). It applies from that organization for Enterprise Frontier Safeguards (EFS), a beta program.

The admin first gathers IDs for the company's other Claude organizations and for the AWS accounts, Azure subscriptions and Google Cloud projects that use Claude, noting project numbers for Google Cloud. The product team confirms that outside people use the product, reports that they can't prompt the model, and supplies a link and brief description. The product is therefore not a promptable offering, the term for a product where outside users prompt the model and receive open-ended responses.

Next, the admin visits https://portal.anthropic.com/programs/efs-application, signs in with a Console account, selects the applying organization and clicks **Start application**. Someone creating a new account there would pick **Company or organization**.

The company hopes to use supported Covered Models, the models that require data retention, under Legacy ZDR in its product. The application's data retention exemption won't provide that. Any product for outside people counts as **Customer use**, promptable or not. Because the company can't undo that setting itself after Finish setup assigns it, the route must be chosen beforehand.

Two routes are open. One is accepting separate terms, which the Verification Portal presents after approval once an organization is set to **Customer use**. The other is asking the account team or Anthropic support for equal access without those terms, available because the company has no promptable offering. A company with a promptable offering would have only the terms route and could extend access only to eligible customers.